**`timeout_error` on a workflow run**

`timeout_error` is the error type of a workflow run that reached its lifetime limit. In Claude Managed Agents (beta), a workflow run executes a program that the agent wrote, and the agent can set the limit when it starts the run. The `result` of `workflow_run.status_ended` then looks like this:

```json
{"type": "error", "error": {"type": "timeout_error", "message": "..."}}
```

Pauses and time spent waiting on your client both count toward the lifetime, so an idle run can end this way.